OSS Scanner, which Anthropic announced on Oct 8, 2026, scans eligible open-source projects that have opted in. According to Anthropic, the scans are run regularly and in depth, and they are carried out by its strongest models, with Claude Mythos among them. There is no charge: a project that joins OSS Scanner pays nothing for being scanned.